Connectors in the Zoom Plugin for Claude are the bundled MCP servers, and connecting them adds three things. The first is live MCP tool discovery and execution against Zoom-hosted MCP servers. The second is real meeting-search, recording-resource, and document workflows. The third is Whiteboard-specific tool access, which the plugin's CONNECTORS.md qualifies with the words "when applicable."